**`stop_reason == "tool_use"` as the condition of a hand-written loop (Python)**

The stop reason `tool_use` on the Claude Messages API means Claude is calling a tool. A `while True` loop in the Anthropic Python SDK branches on it: run the tools, append Claude's content as an assistant message, append the results as a user message, and call again. Any other stop reason returns the response as final. `execute_tools` is the application's own function. Async tools are not supported by this loop.

```python
def complete_tool_workflow(client, user_query, tools):
    messages = [{"role": "user", "content": user_query}]

    while True:
        response = client.messages.create(
            model="claude-opus-5-6",
            max_tokens=1024,
            messages=messages,
            tools=tools,
        )

        if response.stop_reason == "tool_use":
            tool_results = execute_tools(response.content)
            messages.append({"role": "assistant", "content": response.content})
            messages.append({"role": "user", "content": tool_results})
        else:
            return response
```